After an update, Marcus, a backend engineer, noticed that new Claude Code sessions in his terminal opened in a different permission mode, although he had never chosen one. His teammate saw the same thing in VS Code on another plan and provider.

Both were seeing a change from Claude Code 2.1.284 (September 28, 2026). That release made interactive terminal and VS Code sessions start in auto mode, one of Claude Code's permission modes, whenever no permission mode is configured. It applied on every plan and every provider, which explains why the two accounts behaved alike.

The new starting point only fills a gap in configuration. The `permissions.defaultMode` setting still overrides it, so Marcus can set `permissions.defaultMode` to the mode he prefers, and his sessions will start in that mode instead of auto mode.